**Annotated terminal session: Docker Compose, with risk detection missing from the console**

This walkthrough covers a self-hosted Claude Managed Agents server on Docker Compose whose console doesn't offer risk detection, the feature that checks agent sessions and flags risky ones.

**Read first.** The log comes before any restart:

```
docker compose logs migrate cma-server
```

On Kubernetes, the equivalent is `kubectl -n cma-server logs -l anthropic.com/role=server --tail=-1 --prefix`.

**Rule out the release and the setting.** The server must run a release that includes risk detection, so upgrade if it doesn't. Look in the settings file next: a `risk_detection.serve` value of `false` has to be removed and the change applied. Docker Compose adds one more place to look. If `.env` has a line that sets `CMA_RISK_DETECTION__SERVE`, delete the line and follow the Docker Compose restart step.

**Prepare the terminal.** Suppose the startup log contains `the database has not applied`. The repair involves `docker compose up`, which has two conditions. No variables beginning with `ANTHROPIC_`, `CMA_`, or `SSL_CERT_`, and no proxy variables, may be set in the terminal. The command also has to use the `COMPOSE_FILE` value or `-f` options that originally started the stack.

**Rerun the migration.** In that clean terminal, run the two commands in this order, adding the stack's `-f` options if it was started with any:

```
docker compose up -d
docker compose restart cma-server
```

The same log text has different remedies elsewhere. A Kubernetes deployment runs the migration when you apply the change. Any other deployment runs `cma-server migrate` and then restarts the servers.